Devin, a data analyst who writes some Python, is reading through a spreadsheet agent demo and wonders which libraries do the actual work. He needs one tool that can write formatted workbooks with live formulas and another for crunching numbers, and he is about to go shopping for packages himself.

The Excel demo agent in `excel-demo/agent` of the anthropics/claude-agent-sdk-demos repository (Claude Agent SDK demos) already covers both jobs. Its Python virtual environment, an isolated set of packages, lives in the `.venv` folder and contains two packages:

- `openpyxl`, for creating and editing Excel files with formulas and formatting
- `pandas`, for data analysis and manipulation

To use them, Devin activates the environment from the agent folder first:

```bash
source .venv/bin/activate
```